**Signaling versus media: comparing the two Zoom RTMS WebSockets**

Zoom's RTMS protocol needs two WebSocket connections, and they carry different traffic. The comparison below follows the manual WebSocket example in the RTMS skill of the Zoom plugin for Claude, where every message has a numeric `msg_type`.

| | Signaling WebSocket | Media WebSocket |
|---|---|---|
| Role | Control plane | Data plane |
| Handles | Handshake, heartbeat, start/stop | Audio, video, transcript, chat, share |
| Characteristic incoming types | 6 EVENT_UPDATE, 8 STREAM_STATE_UPDATE, 9 SESSION_STATE_UPDATE | 14 audio, 15 video, 16 screen share, 17 transcript, 18 chat |

On the signaling side, an EVENT_UPDATE contains a second number, the event type. Type 2 is ACTIVE_SPEAKER_CHANGE, 3 is PARTICIPANT_JOIN, 4 is PARTICIPANT_LEAVE, 5 is SHARING_START, 6 is SHARING_STOP, 8 is PARTICIPANT_VIDEO_ON and 9 is PARTICIPANT_VIDEO_OFF. The numbers 6, 8 and 9 therefore mean one thing as a `msg_type` and another as an event type.

On the media side, the example treats `content` in two ways. Audio, video and share content is decoded from base64 into a buffer. Transcript and chat content is already text and is logged directly next to `user_name`.

Heartbeats are common to both connections. KEEP_ALIVE_REQ (`msg_type` 12) arrives on signaling and on media, and the reply must use whichever socket received the request. The reply is KEEP_ALIVE_RESP, which echoes the incoming `timestamp`. The media version looks like this:

```javascript
mediaWs.send(JSON.stringify({
  msg_type: 13,               // KEEP_ALIVE_RESP
  timestamp: msg.timestamp
}));
```

The signaling version sends the same body through `signalingWs`.